# Who reports each step of a Claude Messages request?

Work done on the Claude API's side is reported by the API: handling the request, each model request, and each use of a server tool or MCP connector tool that it runs. Work done in your application is reported by the Anthropic SDK, once SDK tracing is set up: sending each request, running the tool runner helper, and executing your custom tools. In OpenTelemetry span names, the API's share includes the `anthropic.messages.create` server span and `anthropic.model_request`. The SDK's share is the client spans, `anthropic.custom_tool_use`, and `anthropic.messages.tool_runner`.